A partnerships manager met someone at a dinner and has only a name and an employer. His company's workspace has no record of her.

Claude can still look. The contact-research skill in the Common Room plugin (anthropics/knowledge-work-plugins) tells it to search Prospector, Common Room's data for people not yet in the workspace, by name and company. When the person is found there, the skill uses a short output:

```
## [Name] — Prospector (not in your workspace)

**Person:** [role, company — only fields returned]
**Company:** [employees, sub-industry, technologies, location — only fields returned]

**Next step:** "Want me to save [Name] as a contact in Common Room?"
```

Both lines show only the fields that came back. The output is brief because Prospector has no activity, scores or Spark research. Reading Prospector adds nothing to the workspace, so the closing question leaves saving up to the manager.